The batch output limit to observe on Claude Opus 5.6 is 128,000 tokens for each batch request. Apply it when you migrate from Claude Opus 5.5, 5, 4.8, 4.7, or 4.6, or from Claude Sonnet 5.5 or Claude Sonnet 5. If any request in your batches asks for more output tokens than that, lower the value as part of changing the model ID to `claude-opus-5-6`.